Running an agent that keeps state over a session, inside a managed cloud sandbox, is something the Claude API supports in beta. Code does it through `POST /v1/sessions` and `GET /v1/sessions/{id}/events/stream`, with `{id}` as the placeholder for a particular session in the second path. These endpoints for stateful agent sessions belong to the Sessions API.